Ruth inherited an old script that writes product descriptions for her family's online pottery shop. It builds one long prompt string with special markers for the human and assistant turns. She upgraded the Anthropic Python SDK from `0.x` to v1, and the script's import of those markers and its main call no longer exist in the library.

The script used the legacy Text Completions API, which version 1 removed. That removal covers `client.completions.create()` and the constants `HUMAN_PROMPT` and `AI_PROMPT`. The two constants have no replacement, so Ruth deletes them and moves the call to `client.messages.create()`:

```python
# Before (0.x)
client.completions.create(...)

# After (v1)
client.messages.create(...)
```

If she uses Claude Code, she can run `/claude-api upgrade python` in the project, let it make the migration edits, and review the diff.